Enterprise Frontier Safeguards (EFS), which is in beta, cannot be combined with some Anthropic access programs. For that reason, an applicant should tell its Anthropic account team or Anthropic support which programs its organizations use. The Cyber Verification Program is compatible, so it can be used together with EFS.